S&P - Deterministic Retrieval is described in its Claude marketplace listing as ideal for four kinds of work: company-specific research, financial analysis, transcript intelligence and multi-entity comparisons. The plugin, which Kensho built, supplies large language models and agent-based systems with structured, API-driven access to S&P Global data. The assessment of where it fits is the listing's own.